**Q: Messages sent to our existing Claude Managed Agents sessions suddenly come back as 400s. The code hasn't changed in weeks. Where do I look?**

Look at the error code in the response. If it's `workspace_human_review_disabled`, the workspace has Anthropic Human Review (the review of automated safety findings by a small Anthropic team) turned off and doesn't meet the conditions for running sessions in that state. The 400 usually appears both when you create a session and when you send one a message.

The failure isn't always that early. In some workspaces the request is accepted, and the session fails later, when it runs. To avoid these limits, run your Claude Managed Agents sessions in a workspace that has Anthropic Human Review on.